**Spotting tool executions in an OpenTelemetry trace**

Tool runs traced by the Claude API or the Anthropic SDK show up as `INTERNAL` spans whose names end with the tool's own name. The part before the space tells you the category of tool. Server tools and Managed Agents agent toolset tools appear as `anthropic.tool_use <tool>`, MCP tools as `anthropic.mcp_tool_use <tool>`, and application-defined tools run by a tool runner as `anthropic.custom_tool_use <tool>`, with `<tool>` replaced by the tool name.